**Troubleshooting an agent that uses tools with the Messages API**

An agent built on Anthropic's Messages API gives Claude a set of tools, and Claude chooses which of them to call while it works on a request. When such an agent disappoints, begin with the problem that bothers you or your users most, and apply the fix that suits that problem. Three symptoms and their fixes follow.

*Symptom: tool calls come out wrong.*
Three measures address this. First, write each tool's description so that it says when to call the tool and also when not to call it. Second, test the tool calls with an eval, meaning a test that checks whether the calls are the ones you wanted. Third, turn on strict tool use.

*Symptom: users wait without knowing what the agent is doing.*
Stream the response. With streaming, users can see which tool Claude chose while they are still waiting for the answer.

*Symptom: the agent costs too much to run.*
Measure the input tokens in each request, so that you have a number to work from. Cache your tool definitions, and use programmatic tool calling.

*More than one symptom at once.*
Rank the symptoms by how much trouble each causes. If users mostly complain about wrong tool calls, work on descriptions, the eval and strict tool use first. If the bill is the pressing matter, begin with token measurement, caching and programmatic tool calling.

*A symptom that is not listed here.*
Anthropic's Troubleshooting tool use page lists each symptom together with its likely cause and the fix.